**The agent feedback loop in Claude Code**

Claude Code, Anthropic's agentic coding solution, is a setting where Claude often operates in a specific feedback loop, according to Anthropic's September 29, 2025 article "Building agents with the Claude Agent SDK":

gather context -> take action -> verify work -> repeat

Anthropic presents this loop as a useful way to think about other agents and about which capabilities they should be given. The article illustrates it by walking through how an email agent might be built with the Claude Agent SDK.